A fleet administrator at a publishing house has a working JSON file of rules for Claude's safety review. Editors use Macs and the finance team uses Windows PCs, all with Claude Desktop on 3P, and she would like to ship the rules by profile and registry.

Her file is a `managed-settings.json` with Claude Code's `autoMode` settings, which tune the Auto mode classifier that blocks actions it judges risky. It carries over to both platforms:

- **macOS**: a configuration profile for Claude Code uses the same keys as `managed-settings.json`, with nested settings as dictionaries and lists as arrays. `autoMode` becomes a dictionary, and `environment` an array inside it.
- **Windows**: a registry policy holds the file's JSON in the `Settings` value under `HKLM\SOFTWARE\Policies\ClaudeCode`.

Where a device already has a Claude Code managed source, she adds the `autoMode` block to that one.